**Resume picker and teammate navigation in Claude Code 2.1.47**

The resume picker in Claude Code initially listed 10 sessions until version 2.1.47 (February 18, 2026) increased that count to 50 for faster session discovery. Teammate navigation changed in the same release. It had used both Shift+Up and Shift+Down, and it was simplified to Shift+Down alone, with wrapping.